The re-run policy for Claude's effort setting (how much thinking, tool calling, and self-verification the model does) runs every task at a low level and repeats only the failures at a higher level. For tasks with a checkable outcome, it is cheaper than a fixed effort setting. It needs a failure signal such as tests, and a checker that passes bad work lets those failures through. It also costs latency, since each first-pass failure takes two runs' worth of wall-clock time.